A retired schoolteacher named Harold hesitates before typing his mobile number into the Claude sign-up form. He has given his number to websites before and regretted it, and he would like to know why Claude wants it and what else it might be used for.

Claude asks new users to verify a phone number because doing so helps prevent spam and abuse. The number has a single job: it is used only for account verification and not for any other purpose. For Harold, that means he enters the number, receives a code by text message, and types the code in to finish creating his Claude account. Verifying the account is the only use Anthropic makes of the number he supplied.